Two MCP server connections cannot share a name on one Claude Managed Agents agent, and a twenty-first connection exceeds the limit of 20. These connections give the agent standardized third-party capabilities, GitHub and Asana being examples, and they are declared in `mcp_servers`. A different maximum, 256, covers the agent's tool entries, whether those are custom client-side tools, MCP tools of type `mcp_toolset` or the pre-built `agent_toolset_20260401`. All three kinds share that maximum inside the `tools` array of `agents.create()`.